**A realistic fixture for a parser test**

Samuel is building an admin page for his bank's Claude Enterprise organization and is still waiting for an API key. He had been making up sample JSON for his tests and guessing at the values.

A better fixture is Anthropic's example 200 response for Get Plugin Marketplace (`GET /v1/organizations/plugin_marketplaces/{marketplace_id}`) in the Claude API's Plugins API:

```json
{
  "id": "marketplace_01HxQ3v9KpZ2mTn8RwLc4Ys7",
  "created_at": "2026-03-14T09:26:53.589793Z",
  "default_installation_preference": "auto_install",
  "last_sync_ended_at": "2026-03-14T09:26:53.589793Z",
  "last_sync_read_sha": "9fceb02d0ae598e95dc970b74767f19372d61af8",
  "name": "engineering-tools",
  "owner": {
    "type": "organization"
  },
  "source": "directory",
  "sync_status": "success",
  "type": "plugin_marketplace"
}
```

The marketplace is named `engineering-tools` and has `type` `"plugin_marketplace"`. Its `default_installation_preference` is `"auto_install"`, its `source` is `"directory"`, its `sync_status` is `"success"`, and its `owner` has type `"organization"`. These are one example's values, so Samuel's tests should not treat them as the only ones possible.